**breakdown-to-next-report without sensor data**

The breakdown-to-next-report skill in the Claude for Manufacturing plugin treats having no sensor data for an asset as very common, since most machines are not instrumented. In that case it tells Claude to proceed on maintenance history, close-out notes, photos and the manufacturer's manual. Claude must also say clearly that sensor evidence was unavailable. The same instruction applies when the historian export, the CSV that supplies the sensor window around the failure, is not available.